An analytics chatbot rebuilds a sales report through a job that runs for minutes. Its developer wants the exact order of messages for keeping the chat alive during the rebuild. Async tools on the Claude Messages API follow this sequence:

1. Claude calls the report tool with a `tool_use` block.
2. The application starts the job and sends Claude a `tool_result` block whose `status` is `"running"`.
3. The conversation goes on. Claude can make other calls and reply to the user, and then it waits or ends its turn.
4. The job returns its output, and the application sends the outcome in another `tool_result` block for the same call.
5. Claude answers.

For the waiting in step 3, Claude calls the wait tool, which the application declares in `tools` and answers itself.